**Handling `stop_reason === "refusal"` in the TypeScript MCP client**

A `stop_reason` of `"refusal"` in a Messages API response means the model declined to answer. The TypeScript "Build an MCP client" tutorial for the Model Context Protocol (SDK 2.0.0 or higher, model `claude-haiku-5-5`) responds by cutting `this.messages` back to `historyLength`, the length saved before the query was added. A follow-up question then does not resend the refused query. The client reports the refusal and leaves the loop.

```typescript
if (response.stop_reason === "refusal") {
  this.messages.length = historyLength;
  finalText.push("[The model declined to answer; the query is not kept in history]");
  break;
}
```